`resumption`, when enabled on a message thread (beta) in the Anthropic Python SDK, carries the arguments of a call whose reply stopped early over to the resume. Credentials are included, while the stopped call's `fallback_credit_token` is not. The carry-over applies unless you pass new arguments or replace them with `thread.update()`. Passing new `extra_headers` replaces all the earlier ones, `Authorization` among them. A resume that changes most request fields is rejected by the API.